**Q: I forward alerts into Claude Code through a channel and want my dashboard to show which ones Claude picked up. How do I get receipts?**

Build the confirmation into your own server, because Claude Code doesn't acknowledge channel notifications. A channel is an MCP server that pushes events into a session (research preview), and its `mcp.notification()` call only tells you the message was written to the transport.

The approach has two parts. Track the state of each event in your server, and expose a reply tool, a standard MCP tool that Claude can call to report status back. When Claude calls the tool, your handler updates the record for that event.

Exposing the tool requires `tools: {}` in the `Server` capabilities, handlers for the tool, and an `instructions` string telling Claude when to call it and which tag attribute to pass back.